**No workspace uses the bucket, yet you still keep it**

Between removing your Amazon S3 bucket from its final workspace and revoking Anthropic's access, there is a period when neither the bucket nor that access may go away. You close the period by deleting the storage destination, except on Claude Platform on AWS, where it continues. Access comes off only after that delete completes, or on your Anthropic account team's word. Enterprise Frontier Safeguards (beta) labels a bucket in this period **Draining**, under **Storage destinations** in the Claude Console.